**New project, first time asking Claude for schema-shaped JSON. Where does the schema go, and do I need to opt in with a header?**

Put it in `output_config.format`. That is the current field for JSON outputs on the Claude API, and it needs no beta header. Older examples may show `output_format`, the field from the structured outputs beta. It is deprecated, and `output_config.format` replaces it.

In the Anthropic Ruby SDK, you pass a class and the SDK derives the schema:

```ruby
client = Anthropic::Client.new

class ContactInfo < Anthropic::BaseModel
  required :name, String
  required :email, String
end

message = client.messages.create(
  model: Anthropic::Model::CLAUDE_OPUS_5_6,
  max_tokens: 1024,
  messages: [{ role: "user", content: "Extract the contact: John Smith (john@example.com)" }],
  output_config: { format: ContactInfo }
)

puts message.parsed_output
```